**Annotated response: reading a project session entry**

This abridged entry comes from `GET /v1/compliance/apps/sessions/remote`, the Compliance API list of remote sessions for Claude Enterprise organizations.

```json
{
  "id": "cse_01RmTvWxYzAbCdEfGhJkMnP8",
  "user": {
    "id": "user_01WxYzAbCdEfGhJkMnPqRsTu",
    "email_address": "user@example.com"
  },
  "agent_id": null,
  "product_surface": "claude_projects",
  "claude_project_id": "chan_01Hq7ZkXw3Tn5vB8mRc2LdPy",
  "tags": {}
}
```

**`product_surface`.** The value `claude_projects` marks the new projects experience, where a project's conversation and each thread run as one or more remote sessions. A list filtered with `project_ids[]` can hold other values. It returns most sessions moved in from a classic project, and it can return scheduled task runs with their own session that started on or after November 24, 2026. Those keep their surface, such as `cowork_remote`, or `null` for a Claude Code scheduled task run. Task runs inside the conversation or a thread are returned as well.

**`user` and `agent_id`.** The user is the project's owner, and `agent_id` is `null`. If a thread runs on a user's machine, it can also appear as a local session, with no field joining the two records.

**`tags`.** Tags are labels such as a cost code, available to eligible Claude Enterprise organizations and formatted like a chat's `tags` object. Users set them only on sessions that they own outside a project, and both remote session endpoints return them. Project membership explains the `{}` here. Other causes include having no tags, storage under a customer-managed encryption key, and an ineligible organization.

**`claude_project_id`.** Read this field from the list. The transcript response from `/v1/compliance/apps/sessions/remote/{session_id}/messages` gives current tags in `session.tags`, but its `claude_project_id` is always `null`, so it cannot tell you whether a project explains an empty `tags` object.